**How to turn on and share an invite link on a Claude Enterprise plan**

These steps apply to a Claude Enterprise organization that does not use single sign-on (SSO). An invite link lets teammates join the organization without separate email invitations, and on non-SSO Enterprise plans it starts out disabled. SSO organizations have no invite links at all. New Team plan organizations have them enabled by default, so a Team admin can follow the same path and may find the toggle already on.

1. Open Organization settings > Members.
2. Click "Add member."
3. Choose the "By invite link" tab.
4. Check the Invite link toggle and turn it on if it is off. This is how an Admin enables the feature on a non-SSO Enterprise plan.
5. Click the button to the right of the link to copy it.
6. Give the link to the teammates you want to add. A Slack channel, an email thread or a team wiki are all suitable places.

Owners and Primary Owners have a second place to enable invite links: Organization settings > Organization and access.

One date matters after sharing. Ninety days after its creation, the link expires automatically. A link that was pasted into a team wiki, for example, stops working then, and an admin must regenerate it before prospective members can join by link again.